Setting up storage for Enterprise Frontier Safeguards, which is in beta on Claude Platform on AWS, depends on what your signed-in IAM principal is allowed to do. There are two ways to supply the permission. A custom policy can allow the necessary `aws-external-anthropic` actions, including `ActivateAccountExternalStorage` for running **Test setup**, with the resource set as `Resource: "*"`. The other route is the existing policy that already covers storage setup, `AnthropicFullAccess`.